`joinSession` is the Zoom Video SDK UI Toolkit method that starts a video session. In the minimal example from the Zoom plugin's `ui-toolkit/web` skill, where `uitoolkit` is the imported library, it receives two arguments: a container DOM element and the `config` object holding the JWT, session name, user name and feature options. The example then registers a callback with `onSessionJoined`.

```javascript
uitoolkit.joinSession(document.getElementById("container"), config);
uitoolkit.onSessionJoined(() => console.log("Joined"));
```

The callback logs "Joined" once the session has been joined successfully.